**Why Claude cannot search the web by default in Claude for Government**

Members of a Claude for Government agency may find that Claude does not search the web in Claude Desktop or Claude Code. That capability starts switched off, and an administrator has to enable it. Doing so brings up a short description of how search works, which the administrator is asked to acknowledge. The control is named **Web search**, and it sits in the Integrations category of the admin portal's **Config** page.